**Q: Is there a log entry when someone tries to get into a Claude.ai conversation and is refused?**

Yes. The Compliance API records `claude_chat_access_failed` (object `ClaudeChatAccessFailed`) when a user was denied access to a Claude.ai chat conversation. The `claude_chat_id` field identifies the conversation the user was refused, with a value like "claude_chat_01Ab...". The activity also carries an `actor`, plus optional `id`, `created_at`, `organization_id` and `organization_uuid`. To retrieve these denials alone, filter the activity feed by type:

```
GET /v1/compliance/activities?activity_types[]=claude_chat_access_failed
```

Keep paging until `has_more` is `false`, since a page can hold fewer than `limit` activities while more remain.